Pressing send isn't the point at which an organization's AI security server learns about a covered file on claude.ai. A member who attaches a spreadsheet and is still writing the accompanying message has already triggered the request carrying the file's details. Members should hear this from their organization when it uses file checks, the Inference hooks feature in beta for Claude Enterprise.